**Why Claude Desktop asks again about a folder you already trust**

A confirmation dialog may appear in Claude Desktop for a folder that you trusted earlier, and this is expected when the session was started from a link. The path came from outside the app, and any folder supplied through a link counts as untrusted, so the dialog always comes before the folder becomes the working directory. The rule covers the `folder` parameter in both `claude://code/new`, which opens Claude Code, and `claude://cowork/new`, which opens Claude Cowork, on macOS, Windows, and Linux.

```
claude://cowork/new?folder=%2FUsers%2Fme%2Fdocs
```